**Configurations that rule out a Claude beta**

Customer-managed encryption keys, FERPA or K-12 settings, the HIPAA-ready configuration and Zero Data Retention for Claude Code share one consequence on Claude Team and Enterprise plans. An organization with any of them is among those Anthropic excludes from a beta announced on November 20, 2026, and the list is introduced with "including", so it names examples. The beta they can't get is computer use, where Claude operates apps that members approve.